Three kinds of account-level access are distinguished among Zoom's classic OAuth scopes: viewing account info, viewing and managing account info, and viewing and managing sub accounts. The scope names for these are, in that order, `account:read:admin`, `account:write:admin` and `account:master`. Together they make up the whole Account category of the classic scopes reference bundled with the Zoom plugin in the anthropics/knowledge-work-plugins GitHub repository.